**Self-check: true or false on Claude Code 2.1.154 (May 28, 2026)**

**1. Opus 4.8 defaulted to `xhigh` effort.**
False. The default was high effort. The `/effort xhigh` command was offered for the hardest tasks.

**2. Fast mode on Opus 4.8 cost 2.5x the standard rate.**
False, because the numbers are swapped. It cost 2x the standard rate and delivered 2.5x the speed, a fraction of its previous cost.

**3. A developer moving API code from Opus 4.7 to Opus 4.8 could get migration guidance inside Claude Code.**
True. The `/claude-api` skill gained support for Claude Opus 4.8 along with 4.7 → 4.8 migration guidance.

**4. Every model switched to the lean system prompt by default.**
False. Haiku, Sonnet, and Opus 4.7 and earlier were excepted. The lean system prompt became the default for all other models.

**5. Opus 4.8 and Opus 4.7 had the same default system prompt after this release.**
False. Opus 4.7 was among the exceptions and Opus 4.8 was not.

**6. `/simplify` was the command to run when hunting for bugs.**
False after this release. It previously ran the full bug-hunting review of `/code-review --fix`. Version 2.1.154 narrowed it to a cleanup-only review.

**7. `/simplify` reported its findings and left the code alone.**
False. It reviewed reuse, simplification, efficiency, and altitude, and then applied the fixes.